**Making Claude Cowork remember your comparison standards**

After building a competitive comparison in Claude Cowork, you can have later runs follow the same deck template and the same Excel matrix columns. It takes a few minutes of conversation: explain those rules to Claude, then ask it to turn the work done so far in the task into a skill with a name you give it. Look the result over afterward and confirm it is saved, since Claude may not have saved it yet. The outcome is a skill of your own, for example `/competitor-comparison`.